**Planning conversation: a usage dashboard fed by the Activity Feed**

Two engineers are sketching a dashboard of chat creation, built on the Activity Feed of Anthropic's Compliance API.

**Mara:** Which credential do we need?

**Teo:** A Compliance Access Key (`sk-ant-api01-...`) or an Admin API key (`sk-ant-admin01-...`). The one we pick has to hold the `read:compliance_activities` scope.

**Mara:** And what comes back?

**Teo:** A `data` array, with `has_more`, `first_id`, and `last_id` beside it. An activity has `id`, `created_at`, `organization_id`, `organization_uuid`, `actor`, and `type`. A `claude_chat_created` entry can add `claude_chat_id` and `claude_project_id`, and a `user_actor` shows `email_address`, `user_id`, `ip_address`, and `user_agent`.

**Mara:** I don't want every event.

**Teo:** There are hundreds of activity types, so we filter by type. We could also filter by organization, by actor, or by time with `created_at.gte`, `created_at.gt`, `created_at.lte`, and `created_at.lt`.

**Mara:** How fresh is the data?

**Teo:** Activities are queryable within 1 minute. Some `ccr_session_deleted` activities take longer, and Security posture activities can as well. Retention is 6 years, counted over what was recorded; activity from before the Compliance API was first enabled isn't backfilled.

**Mara:** How do we load the history?

**Teo:** With a backfill loop, which pages toward older activities. The first run omits `after_id` to start from the beginning, and a run with a stored cursor starts there. Each request after that sends `after_id=<last_id>` until `has_more` is `false`.

**Mara:** When do we save the cursor?

**Teo:** Last. The final `last_id` is persisted only after every page it covers has been stored.